Running `rm -rf`, dropping database tables, or deleting files or branches counts as destructive. Amending published commits, `git reset --hard` and `git push --force` count as hard to reverse. Pushing code, sending messages, commenting on PRs or issues, and modifying shared infrastructure count as visible to others. These three groups are the examples of actions warranting confirmation in Anthropic's sample prompt for getting Claude Opus 4.6 to check with the user before proceeding.